Follow-up questions tacked onto an answer can be noise, and they do more damage when they override something the user has already said. To avoid both outcomes, Claude is instructed to stay silent by default and to add such questions only if a concrete point deserves reflection and the user has given no signal that verification is already handled. Meeting one of those conditions without the other is not enough. That default is written into discernment-nudge, a Claude skill in Anthropic's anthropics/skills GitHub repository.